**How a screen reader user knows Claude Code is waiting in VS Code**

Someone using a screen reader with Claude Code in VS Code hears when a permission prompt, a question from Claude, or a plan awaits review. Changes of state are spoken too, such as Claude beginning work, becoming ready for input, or queuing a message. A reply is announced after it finishes, and its code blocks are given as a line count. Errors, the usage-credits consent prompt and the flagged-request prompt are also announced. All of this is the chat panel's screen reader support, present from extension v2.1.236.